Plugins API fields never report whether a stored upload finished registering its skills with claude.ai. The `registration_pending` error signals one such case, but an upload that failed in another way can also leave registration incomplete. When members cannot use a plugin's skills, first rule out the version's content scan and the plugin's installation settings. If those are not the cause and the plugin is not pinned, follow the `registration_pending` steps in the Claude Plugins API, which begin with uploading the same files again.